A loop, in the Claude Code team's definition, is an agent repeating cycles of work until a stop condition is met. The team sorts loops into types along four lines: how they are triggered, how they are stopped, which Claude Code primitive is used, and what type of task is most appropriate for each. It adds a caution that not all tasks require complex loops, and it advises starting with the simplest solution and using loop patterns selectively.